Picture two installs of the stack on one Claude Enterprise MCP tunnel. The first install's connect token expires in ten days, while the second's lasts for months. The page in claude.ai says nothing, because its expiry warning appears only 30 days before the last valid token or certificate authority (CA) runs out. That warning also ignores server certificates entirely and arrives too late for **Your own CA** installs, so set your own reminder for each credential.